**Q: My understanding is that Claude Science has something that checks the output before I see it. Correct? What does it catch?**

That's correct. Claude Science, Anthropic's research product in Claude, has a background reviewer. Before you see results, the reviewer can look for claims that it can't trace to evidence and flag what it finds. Anthropic names three kinds of problem that it flags: incorrect citations, untraceable numbers, and figures that don't match their underlying code. A number in a write-up that can't be traced back to evidence is an example of what it is meant to point out.